Before relying on kept thinking after an API-written summary, check the pairing of platform and model, because each platform has a model list to match. Microsoft Foundry (whether hosted on Azure or on Anthropic), Claude Models on Google Cloud (Google managed), Claude Platform on AWS, Amazon Bedrock, and the Claude API all carry the beta, yet a model supported on one may be missing on another. The beta in question is compaction with preserved thinking.